A data engineer at a health insurer is debugging a claims import script. The quickest route seems to be opening a file of real member records in a coding session in her desktop AI app. Her company has enabled the HIPAA configuration, so she assumes it is allowed.

Her app is Claude Desktop on third-party (3P), a deployment mode that routes inference through a provider the organization configures, here Microsoft Foundry. Claude Code and Cowork through Microsoft Foundry aren't HIPAA Eligible Services, even with the HIPAA configuration enabled. The eligibility covers Anthropic's API accessed through Microsoft Foundry, given that configuration and a BAA (business associate agreement) with Anthropic.

She must keep protected health information (PHI) out of Code and Cowork sessions that use Microsoft Foundry, including messages sent from the home screen. She can still debug the script in Code, using test records that contain no PHI.